**Doesn't every Google Cloud location serve the same Claude lineup? I'm about to change `region="global"` in my Python client and assumed nothing else needed checking.**

Verify that before you switch. For Claude Models on Google Cloud (Google managed), the offering Google operates as part of Google Cloud's Agent Platform, Google Cloud publishes which Claude models each region offers. The list is on its "Anthropic Claude models on Agent Platform" page:

https://docs.cloud.google.com/gemini-enterprise-agent-platform/models/partner-models/claude

The value you're editing is the `region` argument in the Anthropic Python SDK:

```python
from anthropic import AnthropicVertex

client = AnthropicVertex(project_id="MY_PROJECT_ID", region="global")
```

Confirm that your model appears for the new region. That Google Cloud page also gives model retirement dates, so look up your model's date during the same visit.